`MessageAccumulator` is the message-accumulation helper in both the Anthropic Java SDK and the Anthropic PHP SDK. It builds the complete `Message` from the events of a Claude Messages API stream. The calls around it differ by language. Java opens the stream with `.createStreaming()`, whose non-streaming counterpart is `client.messages().create()`. PHP opens it with `->createStream()`, whose non-streaming counterpart is `$client->messages->create()`.